**There is no third try**

An app lost the answer to a customer's refresh, resent the refresh token right away, and got another error. Its retries end there. The same holds when the retry goes unanswered or misses its chance to leave in time: the token is retired from use, refreshes for that customer stop, and the customer must be linked again. Had the retry come back from `auth.claude.com` with new tokens, the app would save them and use only those. This is how Linked billing, in the Claude Platform OAuth beta, settles the second refresh request.